`session.status_idle` is the name used on the Claude Managed Agents session stream (beta), but webhooks spell the corresponding type `session.status_idled`, with a final "d". Webhook event types are a separate set from the stream's event types, and some of their names differ. A name seen on the stream therefore can't be assumed to be valid for webhooks.